**Why the self-hosted test script may exit before creating a session**

An immediate failure of the example Claude Code end-to-end test, before any session is dispatched, can come from its startup checks. The capture Stop hook on the runner writes nothing unless its reply directory exists, so the script refuses to continue when that directory is missing. It also needs to know which environment to target and where the replies land, so an unset `CLAUDE_TEST_ENVIRONMENT_ID` or `E2E_REPLY_DIR` ends the run as well.

```bash
: "${CLAUDE_TEST_ENVIRONMENT_ID:?set CLAUDE_TEST_ENVIRONMENT_ID to a ccpool_... id served by a runner on this host}"
```

The script tests self-hosted environments, available in public beta to Team and Enterprise plans.